An embedded-systems developer, Ingrid, suspects that her instruction files have grown too big. She has been opening each one and eyeballing its length.

Claude Code reports this itself. In the terminal, `/status` shows a warning when a file that loads at session start is too large. That covers a `CLAUDE.md` (the persistent instructions file), a rules file, or a file brought in through an `@path` import. With a 200K context window, the warning starts at 40,000 characters per file.

Staying below the per-file figure doesn't rule out a warning. Ingrid's files are each under that size, but Claude Code also warns when such files add up past a combined limit. If she sees either warning, she can trim content or move instructions into path-scoped rules that load only for matching files.